A marketing director is writing a short note to his leadership about a tool that would connect Claude to the company's brand library in Frontify. He wants to quote how the tool is pitched and attribute the wording correctly.

The tool is the Frontify plugin, and its listing in the Claude marketplace describes it as "a faster, more governed way to create and manage your brand content." That phrase is the listing's own claim, so his note should present it as a quotation from the listing.

The sentence closes a description of what the plugin does. Users search brand guidelines, assets and templates in plain language and generate on-brand creative from approved templates. They also upload files, sort them into folders or collections, apply metadata, and route assets through review workflows. He can cite those capabilities beside the quotation to show what it summarizes.